Knowledge that once sat in people's heads and on wikis, such as a team's commands, conventions, architecture and frequent errors, can be written into one file that Claude Code loads whenever a session begins. Everyone on the team shares its upkeep and revises it after mistakes. Getting started takes a repository, an installation of Claude Code and a single engineer familiar with the codebase, with no earlier step required. In "The AI-native SDLC playbook," Anthropic presents this file, CLAUDE.md, as the briefing a new team member would need.